**How long a collapsed band lasts in Claude Code**

A collapsed band, meaning the mod-drawn area above the terminal prompt reduced to one row, stays that way until the user expands it. Running `/clear` doesn't bring it back. The next time Claude Code starts, the band is expanded again. A mod has no way to expand it, so a mod shouldn't use the band as the only place where it shows something the user has to answer.